Endpoint-managed settings are Claude Code policies that IT deploys directly to devices. Delivery takes one of two forms: native OS policies (macOS managed preferences or the Windows registry, through tools such as Jamf, Intune or Group Policy) or a `managed-settings.json` file pushed to a system path. The file should be protected with OS-level permissions so that end users cannot modify it. Compared with server-managed settings, which come from the Claude Enterprise admin console, this channel gives stronger guarantees on enrolled devices, because the OS prevents user tampering.